**Allow for this session in project threads (Claude Desktop 3P)**

**Allow for this session** is offered in threads of a project with a project chat in Claude Desktop on third-party (3P) 20.12914.0 or later, except where `mcpPersistentAlwaysAllowEnabled` is `false`. It covers built-in browser sites with a private IPv4 address, a single-label name, or a name ending in `.local`, `.lan`, `.intranet`, or `.home.arpa`.

Once it's chosen, Claude uses the site in that thread without asking for up to 24 hours or until the app quits, even when nobody is present. Claude still asks before running a script it wrote there, and on a page that embeds another site.